Two legacy routes to Claude usage and cost data exist, and their availability is mirrored. Claude Console organizations have the Usage and Cost API, which takes Admin API credentials. The other route takes an Analytics API key, serves Claude Enterprise (claude.ai) organizations and is unavailable to Claude Console organizations. It consists of the cost and usage endpoints of the Claude Enterprise Analytics API.